**A secrets management system as storage for a Claude API key**

A secrets management system is Anthropic's example of a secure place to save a newly generated Claude API key. After you click "Create key" on the Claude Console's API keys page (platform.claude.com/settings/keys), make sure the resulting key is saved securely. The secrets management system is given as an example; the requirement itself is that the storage location be secure. Version control is a place to avoid.